Getting a draft plan, brief or reply for a piece of marketing work starts with naming the project at hand. It might be a campaign, an event, or leads that are going cold. Once the user says which one they are working on, the drafting is done by the Kowalah plugin, as its Claude marketplace listing describes it.